**Self-test: the Claude API and Anthropic's text watermark**

Supported Claude models produce text that carries Anthropic's text watermark. Each question below is followed by its answer.

**1. Name the models on which sampling parameters should be omitted when output must carry the watermark.**
There are six: Claude Opus 4.6, Claude Sonnet 4.6, Claude Opus 4.5, Claude Sonnet 4.5, Claude Haiku 4.5 and Claude Opus 3. The last of these is easy to forget. Access to Claude Opus 3 is granted on request, and the sampling guidance covers it like the other five.

**2. A request to Claude Sonnet 4.5 sets `top_p` to a non-default value and omits `temperature` and `top_k`. Is the watermark safe?**
No. Those are the three parameters that can affect the watermark, and on the six models above a single non-default value among them is sufficient. The response might come back unwatermarked.

**3. Could the watermark in a published paragraph reveal which company called the API?**
No. Neither the developer nor the organization is encoded in it.

**4. Where does a developer learn whether a particular platform is covered?**
In the support article "How Claude marks AI-generated content," which lists covered models and platforms.

**5. Which resource explains the background of the watermark?**
Anthropic's post "How Claude's text watermark works."